The Long-Horizon Coding Agent Demo (anthropics/riv2025-long-horizon-coding-agent-demo) carries a warning in its README for anyone adapting the code: "treat it as a starting point — not a production-ready template." It singles out three things to review against your own threat model before deploying to any account that holds real workloads or data: the IAM policies, the agent's command allowlist and the test-verification gates.